**Q: I'm new to Zoom's Video SDK for web and my app just isn't working. Is there a short list of things to check before I dig into specific errors?**

Yes. The partner-built Zoom plugin in the anthropics/knowledge-work-plugins repository has a Video SDK skill whose web troubleshooting guide opens with six quick checks:

1. The code follows the SDK lifecycle `createClient() → init() → join() → getMediaStream()`.
2. `getMediaStream()` is called only after `join()` has completed.
3. The app listens for the `peer-video-state-change` event.
4. Video is rendered with `attachVideo()`, not the deprecated `renderVideo()`.
5. The user has granted camera and microphone access in the browser.
6. The browser is a supported one: Chrome 80+, Firefox 75+ or Safari 14+.

The guide advises running through these whenever something isn't working.